The finance director of a home goods retailer keeps reading about flashy AI shopping experiences and wonders whether that is where his company's money would come back soonest.

Often it is not, according to Anthropic's Enterprise AI Transformation Guide for Retail. The guide says consumer-facing AI experiences capture headlines, but the fastest return on investment (ROI) often comes from operational workflows. It names four: demand forecasting, vendor management, compliance documentation and inventory optimization.

The guide calls these back-office use cases "unglamorous" and gives its reasoning: they deliver measurable savings without customer-facing risk. They also build organizational capability and executive support before a retailer expands to higher-visibility applications. Speed matters because, in the guide's view, retail demands fast results, unlike some industries with long development cycles. Following this advice, the director would start in the back office and take on customer-facing work afterward.